**Comparison: Claude's Google Drive connector versus its Docs, Sheets, and Slides connectors**

Claude splits Google file work between two kinds of connector. Google Drive handles files as items to find, store, and share. The Google Docs, Google Sheets, and Google Slides connectors, which are separate from Drive, create those files and edit them.

| Task | Connector |
|---|---|
| Search for a file | Google Drive |
| Upload any file type, with optional auto-convert to Google formats | Google Drive |
| Create folders; share, move, or trash files | Google Drive |
| Save a Claude-generated file directly to Drive | Google Drive, with code execution and file creation enabled |
| Create a new Doc, Sheet, or Slides file | Docs, Sheets, or Slides |
| Edit live in a pane beside the chat while you work in the same file | Docs, Sheets, or Slides |
| Read and work with comments and suggestions | Google Docs |

One job often uses both kinds. Creating a deck from meeting notes falls to the Slides connector, and sharing the finished deck falls to Drive. By default, outside Auto mode, Claude asks for approval before sharing.

To start a live edit, turn on the Docs, Sheets, and Slides connectors, then paste a link to the Google file or ask for a new one by name. If the connector is off, Claude prompts you to connect it and then carries on. Wording determines the output: "make a Google Slides deck from these notes" creates a Google file, while asking for a "deck" or "doc" with no mention of Google creates a local one. Claude can't add charts to Google Slides, and Slides edits may not appear live in the pane.